At a regional insurance company, the operations director has watched several departments use Claude to make their own software: a scheduling tool for field staff in one team, a customer-facing quote form in another. He wonders whether these projects can live somewhere the company can keep an eye on, without moving them between systems as they mature. The Netlify Enterprise listing on the Claude Marketplace is aimed at this case. It addresses teams that build what they need with Claude, ranging from internal team tools to customer apps, and then deploy the results to Netlify. The listing describes Netlify as "a flexible platform you can oversee" and says it holds what teams need to build, iterate on and deploy apps, so a project can go from prototype to production in one place.